Elena has just been given an account on a new cloud server, and her team reaches its models through Amazon Bedrock. The SSH connection from Claude Desktop ends with the card `Couldn't start Claude Code on <host>`, and the details say `No AWS config found`.

This message is about the remote host, where Claude Code needs an inference credential that works. Claude Desktop sees neither a `config` file nor a `credentials` file in the host's AWS folder.

There are two remedies: add the named profile on the host, or make the files readable for Elena's account. After either change, she tries again. If her organization expects a launcher to start Claude Code on that server, the administrator also checks that the host names one.